A `content_block_start` event with a `server_tool_use` block named `web_fetch` signals, in a streamed Claude Messages API response, that Claude has decided to use the web fetch tool. This event carries the block's `type`, `id` and `name` but no URL. The address arrives next, in a `content_block_delta` with the same `index`:

```sse
event: content_block_start
data: {"type": "content_block_start", "index": 1, "content_block": {"type": "server_tool_use", "id": "srvtoolu_xyz789", "name": "web_fetch"}}

event: content_block_delta
data: {"type": "content_block_delta", "index": 1, "delta": {"type": "input_json_delta", "partial_json": "{\"url\":\"https://example.com/article\"}"}}
```